# Worked example: predicting when a Claude Code scheduled task will run

A recurring session-scoped task in Claude Code, scheduled with the `CronCreate` tool, starts at its cron time plus a jitter delay. The delay is at most half the gap to the next run and at most 30 minutes. Tasks written `*/5 * * * *` (every 5 minutes) are exempt.

**Step 1: read the expression.** `0 * * * *` is hourly on the hour and `7 * * * *` is hourly at 7 minutes past. `0 9 * * *` is daily at 9am local, `0 9 * * 1-5` is weekdays at 9am local, and `30 14 15 3 *` is March 15 at 2:30pm local. In the last field, Sunday is `0` or `7` and Saturday is `6`, so `1-5` covers Monday to Friday. If day-of-month is also constrained, either field matching is enough (standard vixie-cron semantics): `0 9 15 * 5` covers each 15th and each Friday.

**Step 2: bound the delay.** Take `7,37 * * * *`. Its runs are 30 minutes apart, so the delay lies between 0 and 15 minutes. The same arithmetic gives 0 to 5 minutes for every 10 minutes. Hourly, daily or rarer schedules reach the cap, at 0 to 30 minutes.

**Step 3: check the spacing.** The gaps in `7,37 * * * *` are equal, so the delay is constant, even in an idle session. If it is 6 minutes, the task runs at 13 and 43 past each hour. A task at `:00` and `:15` has gaps of 15 and 45 minutes, and its lateness can differ between the two.

**Step 4: don't try to cancel the delay.** Editing the minute field moves the run, and Claude Code still adds a delay to the new time.